While building a podcast show-notes generator, a developer pastes a streaming loop into a fresh C# file. The loop prints Claude's text live and gathers the full reply, but he copied it without the lines at the top of the file and needs to know what to import.

Streaming with `MessageContentAggregator`, the Claude API C# SDK helper that collects events into a final `Message`, is set up with three namespaces: `Anthropic`, `Anthropic.Helpers` and `Anthropic.Models.Messages`. He adds the three `using` directives above his code.

```csharp
using Anthropic;
using Anthropic.Helpers;
using Anthropic.Models.Messages;

var aggregator = new MessageContentAggregator();
await foreach (RawMessageStreamEvent streamEvent in client.Messages.CreateStreaming(parameters).CollectAsync(aggregator))
{
    if (streamEvent.TryPickContentBlockDelta(out var delta) &&
        delta.Delta.TryPickText(out var text))
    {
        Console.Write(text.Text);
    }
}
Message message = aggregator.Message();
```

Here `parameters` is the `MessageCreateParams` object that describes his request.